# Incident review: allowlist saved without a warning, nightly build rejected

This example review covers a Claude Platform organization that enabled IP allowlisting, a beta control that rejects covered requests from unlisted public addresses.

**What was done.** From the office, an admin opened the Security page of the Claude Console (platform.claude.com/settings/security) and switched on the **IP allowlist** toggle, which has no effect before a save. The admin clicked **Add entry**, typed the office and data center ranges separated by commas, pressed Enter, clicked **Save**, and confirmed. No lockout warning appeared.

**What broke.** That night, a CI job calling the Messages API received a 403 `permission_error` with the message `Your IP address isn't in this organization's allowed range.`

**Why the save raised no warning.** The settings page tests one thing at save time: the address that the admin is connected from. The office was listed, so the test passed. Servers, teammates, and addresses that the admin might use later are never tested.

**Why it surfaced late.** A change can need up to 15 minutes to apply, and the admin stopped watching soon after that. The CI job runs once a day, so it sent nothing during that period.

**Second gap found.** The team also runs self-hosted sandboxes. Their workers must be on the allowlist like any other network, by public IPv4 and IPv6 address, and they had been left off.

**Follow-up actions.**

1. Add the public addresses of the CI system and the sandbox workers.
2. Before enabling an allowlist, inventory data centers, CI systems, offices, VPNs, proxies, and self-hosted sandbox workers.
3. After each save, watch for 403 `permission_error` responses until daily and weekly jobs have run, and add any missed address.